**Entering and leaving shell mode in Claude Code**

Shell mode in Claude Code, which runs shell commands directly rather than through Claude, starts when you type `!`. Pasting works the same way: if the prompt is empty and the pasted text begins with `!`, Claude Code switches into shell mode automatically. To leave shell mode, press `Escape`, `Backspace`, or `Ctrl+U` on an empty prompt.